**Why some artifact publishes prompt and others don't**

You type a request in Claude Code, Claude publishes a new artifact (a live web page on claude.ai), and no approval dialog appears. That can be normal. Other publishes are held for your approval, or reviewed by the classifier when the session is in auto mode; one example is a publish that declares runtime capabilities such as connector calls. These checks apply outside `bypassPermissions` mode. What determines the behavior is the situation together with the session's permission mode.